You, your identity provider, and the server itself are the only three origins of a credential that works against the server in a deployment where you run Claude Managed Agents yourself. A server-generated example is the token handed to a worker with each piece of work. Anthropic is absent from that list: it neither issues nor keeps these credentials, and it cannot remotely reach the server or read its log. This holds for self-hosted Claude Managed Agents, where the server, its database and the sandboxes are yours to run.